Getting the newest macOS package of Claude Desktop that has finished rolling out takes one URL. A version whose rollout is still incomplete isn't served there, so an administrator of a third-party (3P) deployment checks the served version against the app on the Mac before deploying over it. The URL is the Claude Desktop `.pkg` download link:

```
https://claude.ai/api/desktop/darwin/universal/pkg/latest/redirect
```